In the Models API, the field path `capabilities.async_tools.supported` tells an application whether a given model supports async tools, the Messages API feature for answering slow custom tool calls with `status: "running"` and finishing them later. This check is available on the Claude API and can run before any message request goes out. Its main use is for a model newer than the published list of supported models, which starts at Claude Opus 4.8. An older model answers a request that has the wait tool, a running result or a late result with a 400 error.